**Troubleshooting: reading the response after creating a vault credential**

These entries cover `POST /v1/vaults/{vault_id}/credentials` in the Claude API's Managed Agents beta, which stores a credential in a vault. They refer to this HTTP 200 response for a `static_bearer` credential, a bearer token for an MCP (Model Context Protocol) server:

```json
{
  "id": "vcrd_011CZkZEMt8gZan2iYPQfSkw",
  "archived_at": null,
  "auth": {
    "mcp_server_url": "https://example-server.modelcontextprotocol.io/sse",
    "type": "static_bearer"
  },
  "created_at": "2026-03-15T10:00:00Z",
  "metadata": {
    "environment": "production"
  },
  "type": "vault_credential",
  "updated_at": "2026-03-15T10:00:00Z",
  "vault_id": "vlt_011CZkZDLs7fYzm1hXNPeRjv",
  "display_name": "Example credential"
}
```

**The token I sent is missing.** That is the intended behavior. Sensitive fields are never returned, so `auth` holds just `mcp_server_url` and `type`. Code that compares the returned `auth` with the request has to leave `token` out.

**I can't tell the two IDs apart.** The credential's own identifier is `id`, which starts with `vcrd_`. The parent vault is named in `vault_id`, shown here with a `vlt_` prefix.

**There are two `type` fields.** The top-level one identifies the object and reads `"vault_credential"`. The one inside `auth` gives the authentication kind, here `"static_bearer"`.

**`archived_at` is `null`.** A null value means the credential has not been archived.

**`updated_at` is already set.** For the newly created credential above, it matches `created_at`, and both are RFC 3339 timestamps.

**I want to confirm my labels.** The request sent `"Example credential"` as `display_name` and `{"environment": "production"}` as `metadata`, and both came back unmodified.